**One review call that drops nits but keeps real bugs**

Sometimes a single pass must both find issues and decide which ones to show. Asking for "important" problems is a poor way to arrange this, because the word is qualitative. A better prompt names the consequences that qualify a bug for reporting, for example incorrect behavior, a test failure, or a misleading result. It also names what may be skipped, such as pure style or naming preferences. This concrete reporting threshold is the recommended approach for having Claude Sonnet 5 self-filter its code-review findings.